**Briefing: the Elfcare plugin for Claude**

Elfcare is a plugin listed in the Claude marketplace at claude.com/marketplace/plugins/elfcare. Its listing sums up its purpose in one line: "Explore your Elfcare test results". A person who has an Elfcare account connects that account and can then ask Claude questions about their published health results.

**What the plugin covers.** According to the listing, the published health results that a user can ask Claude about include:

- the doctor summary
- biomarkers
- imaging results
- body composition data
- trends over time

**Terms of access.** Two conditions govern the connection between Claude and an Elfcare account. First, access is read-only, meaning that the connection lets Claude read the results and does not let it change them. Second, access requires the user's consent. The listing states both in a single sentence: "Access is read-only and requires your consent."

**Tools.** A tool is a named operation that a plugin makes available to Claude. The Elfcare plugin provides four of them:

```
get_image
get_marker_history
get_marker_info
get_results
```

All four names begin with `get_`, and two of them, `get_marker_history` and `get_marker_info`, share the word "marker".

**Adding it.** The marketplace page for Elfcare carries an "Add to Claude" link, which opens in a new tab.